A cookware brand's content producer, Leila, has only a head-and-shoulders bedroom portrait of her creator. The script needs the woman standing full-length in a kitchen, in a different outfit. Leila asks whether touching up the existing photo can get her there.

The QuickDesign skill, from the quickdesign plugin in anthropics/claude-plugins-community, normally prefers editing an avatar photo. Its avatar reference reserves compose-style prompts, which ask the model for a new frame, for cases that truly need one:

- The setting must change ("she's now in a kitchen, not a bedroom").
- Several things change at once: outfit, pose, setting and lighting.
- The photo is so far from the target composition that editing isn't viable, for example a portrait when the target is full-body.
- The user explicitly asks for a "polished" or "studio" look.

Leila's scene falls under the first three cases, so a compose-style prompt is the fitting choice.